**Q: Could a single agent in Claude Managed Agents get planning advice from another model, fan work out in the background, and also keep a specialist on call? Or is that three agent definitions?**

One definition covers it. With `multiagent_20261001` as the `type` of its `multiagent` block, the same agent can use all three approaches together:

- an advisor, a model that the primary thread consults mid-turn for guidance
- dynamic workflows, programs that the agent writes to run many agents in the background
- subagents, agents that it delegates to and whose reports it reads

Each one can be turned on or off by itself, so an agent could keep subagents and drop workflows. Multiagent orchestration is in beta. On Amazon Bedrock, neither this type nor advisor models are available.